Before signing off on a quarterly roadmap, the engineering lead of a school timetable assistant asks how stable the "customers pay for their own Claude usage" integration will be, and under what terms it is offered.

That integration is Linked billing, part of Claude Platform OAuth, in which a customer approves an app and Claude API requests are billed to the customer's Claude organization. Claude Platform OAuth is a Beta Service, meaning prerelease software. It is provided under the developer's agreement with Anthropic, such as the Commercial Terms of Service, and under the Service Specific Terms. Endpoints, parameters and behavior can change during the beta, and the service might not be suitable for production use. The lead can plan for that by reading those terms and by reserving time to update the integration when something changes.